Zoom's CRM-Sample app (https://github.com/zoom/CRM-Sample) uses four environment keys, according to the phone skill reference in the Zoom plugin for Claude, a partner-built plugin in the anthropics/knowledge-work-plugins repository. The reference file, `crm-sample-validation.md`, lists them as keys observed in the sample:

```
ZOOM_CLIENT_ID
ZOOM_CLIENT_SECRET
NEXTAUTH_URL
NEXTAUTH_SECRET
```

Two of the names begin with `ZOOM_` and two begin with `NEXTAUTH_`.